**I'm confused about webhooks versus event deltas in Claude Managed Agents. Both seem to be "updates." Which do I want for what?**

They report different things over different channels. Webhooks are notifications sent to your HTTPS endpoint when events happen in your Managed Agents resources, and a change in a session's status is one such event. Event deltas travel on the session event stream, and they are live previews of the agent's response text, delivered while the model is still generating it.

Choose webhooks when a server of yours should hear about resource events like a status change. Choose event deltas when someone is watching the response and should see the text as it forms.